# Code review: moving Anthropic.Vertex from 0.5.0 to 0.7.0

**Pull request summary:** A C# service that calls Claude through Vertex AI upgrades Anthropic.Vertex, the Vertex package of the Anthropic C# SDK, from 0.5.0 to 0.7.0. The author wants SDK traces in staging, no SDK tracing in local test runs, and a shared helper that sends `UserProfiles` requests through `AnthropicVertexClient`.

**Comment 1: the trace source is missing.** The upgrade brings in native OpenTelemetry tracing, which version 0.6.0 added on 2026-10-14. The SDK records its work as spans, the timed units that make up a trace. A tracer provider is the OpenTelemetry component that collects spans from named sources, and ours does not list the SDK yet. Please add this source to it, including the asterisk:

```
com.anthropic.sdk.csharp*
```

**Comment 2: the test script needs a real off switch.** There are two ways to disable the tracing. One is to initialize the client with `OpenTelemetry = false`. The other is an environment variable, which suits the test script because it needs no C# change:

```bash
export ANTHROPIC_OPEN_TELEMETRY=false
```

**Comment 3 (blocking): the shared helper cannot work on this client.** `AnthropicVertexClient` does not support `UserProfiles` requests. Version 0.7.0, released 2026-10-20, made these requests throw `NotSupportedException`, so the helper will fail on the very version that this pull request installs. A retry around the call would not help, because the exception reports an unsupported operation. Please remove the `UserProfiles` call from the Vertex code path.

**Verdict:** Changes are requested. I will approve once the source is registered and the `UserProfiles` call is gone.